Every labelled shape on a plant's floor plan needs a stored position in Anthropic's claude-for-manufacturing plugin, while an unlabeled shape that the person identified as not a machine is left out. Positions are measured from the drawing's top left corner and normalized 0 to 1, so a `Box` value such as `0.07,0.16,0.16,0.22` gives `x,y,w,h`. The contract `floor-layout.md` collects these as machine rows in a single pipe table whose columns, all required, are `Label`, `Asset`, `Asset name`, `Box`, `Zone`, `Read`, `Status` and `Confirmed at`.